**If I run Claude Managed Agents (beta) on my own workers, does zero data retention apply? And how long do session transcripts stick around?**

As a rule, Claude Managed Agents isn't eligible for zero data retention (ZDR). One exception exists: self-hosted Managed Agents under Legacy ZDR. Self-hosting is only half of that condition, because the exception is tied specifically to Legacy ZDR.

On retention, a Managed Agents session is a stateful resource. Its transcript is kept until you delete it, so finishing the work in a session doesn't make the transcript go away. When you no longer want a transcript stored, deleting it is your step to take.